**Q: So once /claim-chart finishes, it just drops the files in a folder and I have to open them to learn anything?**

No, a summary comes with them. After writing the chart, the /claim-chart skill in the litigation-legal plugin of Anthropic's claude-for-legal repository has Claude give a one-screen readout. It covers the claims, counts or patent claims, the targets, the jurisdiction and the phase. It gives element counts by state: charted, supported/mapped, partial, disputed, gap or needs-evidence, and not-found. It presents the gap list (civil mode) or needs-evidence list (patent mode) as the priority list, and it says where the output files are. The readout also reminds you that every cell is a lead and that the chart is a draft, not a contention, brief or order of proof.